**A teammate uploaded our expense-report skill with the Skills API last week. What exactly goes in my agent definition to use it?**

Add an entry to the agent's `skills` array with `type` set to `"custom"` and `skill_id` set to the ID that the Skills API holds for that skill, a value like `"skill_abc123"`. Custom skills in Claude Managed Agents are the ones created in your organization, and they are referenced by ID, whereas pre-built Anthropic skills are referenced by name. In TypeScript the entry looks like this:

```ts
skills: [
  { type: "custom", skill_id: "skill_abc123", version: "latest" },
]
```

The array is part of the `client.beta.agents.create` call, which uses the `managed-agents-2026-04-01` beta. The `version` field is optional and defaults to `"latest"`.